A shortened prompt looks like a clear win for a team whose Claude app spots cancellation threats in gym members' emails. On 100 labeled emails, 20 of them real threats, accuracy rose from 88% to 90%. A month later, staff notice members leaving who were never flagged.

The made-up counts explain it. The old prompt caught 18 threats and raised 10 false alarms. The new one caught 11 and raised one. Recall (the share of real threats caught) fell from 90% to 55%, while precision (the share of flags that were correct) went up.

In an eval of a Claude app, a variant that wins on overall accuracy may have quietly traded recall for precision or shifted the false-positive rate, and a single accuracy or pass-rate number hides the trade. Before declaring a winner, compare precision, recall, specificity and false-positive rate separately for each variant.